State for the organization resources of the Anthropic Terraform provider (beta) is free of secrets, but it isn't uninformative. It shows which people and which service accounts can act in your organization. Among other things, it records how workspaces and service accounts are laid out, along with your federation issuers and rules. Members' names, emails and roles are added if the configuration uses the `anthropic_organization_user` or `anthropic_organization_users` data source.